A Java study-guide generator on `claude-opus-4-7` offers a "start over from here" button that rebuilds the chat from its saved settings. The rebuilt chat returns a 400 error about too many `cache_control` blocks, and the request options configured earlier are gone.

The button starts a new message thread (beta, header `message-threads-2026-08-12`) from the SDK helper's params, which hold its fields and the full conversation. They are read with `thread.params()` in Java, `thread.params` in Python, TypeScript, and Ruby, `thread.Params` in C# and Go, and `$thread->params()` in PHP.

Two traps explain the symptoms. First, a thread started from the params sends each message exactly as it was given, including old `cache_control` breakpoints (prompt caching markers). The limit is 4, so the extras must be removed. Second, the params leave out the request options in every SDK except Ruby, so the Java code has to pass them again.